Aiko, an office manager at an architecture firm, wants a list of colleagues to nudge because they never took up their invitation to the firm's Anthropic organization. The report she gets is cluttered with people who joined long ago.

The clutter comes from the default behavior of List Invites (`GET /v1/organizations/invites`, in the Claude API's beta organization API). When the `statuses[]` query parameter is omitted, the endpoint returns `pending`, `accepted` and `expired` invites alike. Those three are also the values that the parameter accepts. It can be repeated, and repeated values are OR'ed together, so asking for two statuses leaves out the third:

```bash
curl -G https://api.anthropic.com/v1/organizations/invites \
    -d 'statuses[]=pending' \
    -d 'statuses[]=expired' \
    -H 'anthropic-version: 2026-10-21' \
    -H "Authorization: Bearer $ANTHROPIC_API_KEY"
```

Sending only `statuses[]=pending` would drop the expired invites as well.